**Does a federation token bypass address restrictions?**

Authenticating with a Workload Identity Federation token (a short-lived alternative to an API key) doesn't exempt a call from a Claude Platform organization's address check. Calls to the Skills, Files, Models, Token counting, Message Batches, and Messages endpoints of the Claude API must come from a listed range, whichever of the two credentials they carry. Opening the Claude Console UI is restricted as well. The control behind these checks is the IP allowlist, which is in beta.